A property management firm holds several accounts with a maintenance-ticket vendor. Its developer wonders how the vendor can tell which account an unattended agent means, since the firm registers the same issuer URL everywhere.

Workload authorization grants, a by-request beta of Claude Managed Agents that lets an agent call an MCP server as itself, handle this with the optional `aud_tenant` field. The name abbreviates "audience tenant". The audience is the authorization server receiving the grant, and the tenant is the firm's account there. One such server commonly hosts many accounts, and the issuer identifies the organization identically across all of its accounts, so `aud_tenant` lets the server issue a token for the right one.

The credential's `auth` object looks like this:

```json
{
  "type": "wag",
  "mcp_server_url": "https://mcp.example.com/mcp",
  "aud_tenant": "acme-prod"
}
```

Java and PHP call the field `audTenant`, while C# and Go use `AudTenant`.